**From First Message to First Reply: A Sequence in the Telegram Plugin for Claude Code**

This sequence follows a new sender through the Telegram plugin for Claude Code under the default pairing policy.

1. **An unknown person sends the bot a direct message.** The server consults `~/.claude/channels/telegram/access.json`, the file that holds all access state and that it re-reads on every inbound message.

2. **The bot drops the message and replies with a 6-character code**, such as `a4f91c`.

3. **The owner responds in the assistant session.** Running `/telegram:access deny a4f91c` would throw the code away without telling the sender. Here the owner approves:

```
/telegram:access pair a4f91c
```

4. **The skill command edits the file.** The sender joins `allowFrom` and receives a confirmation on Telegram. No restart is needed, because the next message triggers a fresh read.

5. **The sender writes again, and the message passes through.** If `ackReaction` is set, for example with `/telegram:access set ackReaction 👀`, the bot reacts on receipt. Only emoji on Telegram's fixed whitelist work, among them 👍, 🔥, 🎉 and 👀, and any other is silently ignored. The command `/telegram:access set ackReaction ""` disables the reaction.

6. **A long response is split into chunks.** The `replyToMode` setting decides how they attach to the sender's message. With the default, `first`, only the first chunk is threaded under it. With `all` every chunk is threaded, and with `off` each is sent standalone.